**Does infringement-triage in the claude-for-legal IP plugin just tell me to send a cease-and-desist every time?**

No. A cease-and-desist (C&D) letter is only one of four possible outcomes. The infringement-triage skill in the `ip-legal` plugin, part of Anthropic's claude-for-legal repository, starts from an apparent infringement and decides how to respond: ignore it, send a soft letter, send a C&D, or file. You run it as `/ip-legal:infringement-triage [context]`, and the question it addresses is whether the matter is worth pursuing and how. Like every output of the plugin, the result is a draft for attorney review and not a legal conclusion, so a lawyer still verifies and decides.